An audiobook studio has Claude draft lengthy original scripts in bulk, and some may need a second request to carry on. Its developer already uses two beta options in live calls and wonders which ones can move to the cheaper background job.

The Message Batches API accepts most beta features, though not all. Resumable Messages, a beta feature that continues a long response in a later request, can be included in a Message Batch, and it matches the studio's need for long scripts.

The beta Server timeout parameter, `server_timeout_minutes`, is not supported. A batch request uses the default server timeout, and including the parameter returns a validation error. The developer keeps Resumable Messages in the batched script requests and removes `server_timeout_minutes` from each one before submitting.